**Apply Changes** and **Export** are two actions in Claude Desktop's configuration window (Developer → Configure Third-Party Inference…). **Apply Changes** writes the configuration to your own Claude settings and relaunches the app, which lets you test it on your machine. **Export** produces the configuration in a format you choose, for deploying to a fleet through MDM, and it does not modify your local settings. The usual order is to apply first, confirm that the configuration works, and then export.